# Worked example: getting a Claude Code Desktop scheduled task to run unattended

Priya creates a local scheduled task in the Claude Code Desktop app that updates a changelog file in her project folder each morning. A run that hits a permission prompt stalls until someone answers, so she rehearses it first.

**Starting point.** Every scheduled task carries its own permission mode, chosen at creation or in a later edit. The allow rules Priya keeps in `~/.claude/settings.json` also hold for the task's sessions.

**Rehearsal.** Right after creating the task she clicks **Run now** on its detail page. She opens the run by clicking its row in the **History** list, which brings up the session where she can follow Claude's actions, inspect changes and respond to prompts. For each prompt she selects "always allow." Later runs will skip most of these, and the detail page lets her review or revoke the approvals.

**First exception: file edits.** One prompt asks to edit the changelog inside the task's folder. Choosing "always allow" there switches only the current session to **Accept edits**. To make it last, she edits the task and sets its permission mode to **Accept edits**.

**Second exception: an interactive MCP tool.** Her instructions also lead Claude to call an MCP tool marked `requiresUserInteraction`. Such tools ask on every call and show no always-allow choice, so any run that calls this one stalls, each time, whatever she approved before. Priya removes that step from the instructions.

**If a stall still happens.** She goes back to **History**, opens the waiting run's session and answers the prompt there.